**Is there a cap on how many skills an MCP server lists?**

The size limits put no ceiling on the number of skills a server offers, and they set no number that a host has to accept either. A skills listing can be arbitrarily large, which partly explains why hosts fetch a skill's files only when needed. The figures of 512 resources and 16 MiB measure something narrower, namely how much a host is exposed to from one skill. That is why SEP-2640, the Model Context Protocol Skills Extension proposal (created 2026-04-23, Final), defines them as per-skill limits.